**Writing a genomic analysis prompt for Claude**

An effective genomic analysis prompt for Claude has three parts. It describes the attached dataset, for example a single-cell dataset of gene expression differences between adult and pediatric liver samples. It names the focus, such as parenchymal cells and how they differ between adult and pediatric liver. It then asks for specific outputs: a review of the differentially expressed genes, a heatmap, and the pathways or sets of genes enriched in each sample.